**Q: Someone on my sales team mentioned an Apollo skill for Claude that builds contact cards. What is it, and where does it live?**

That is enrich-lead, one of the skills in the partner-built Apollo plugin for Claude Code and Cowork. Its file is `partner-built/apollo/skills/enrich-lead/SKILL.md` in the GitHub repository anthropics/knowledge-work-plugins.

The skill describes its job as "instant lead enrichment," meaning that it turns a small piece of identifying information into a full record. You supply a name, a company, a LinkedIn URL or an email address. In return you get a full contact card with the person's email, phone and title, intel about their company, and next actions to choose from.